`registration_pending` in the Claude Plugins API (files stored, skills not fully registered with claude.ai) is handled by uploading the same files again. Do so even when the response has `x-should-retry: false` or the first version's scan is still `processing`.

* **Create a plugin:** The plugin exists. Upload the files as a version of `details.plugin_id`. Resending the create returns `409 plugin_name_taken`.
* **Create a version:** The version was stored as `details.plugin_version_id`. Wait for `retry-after` if the header is present, then send the same request again.